A foundation grants officer reviewing labor organizations wants to know how many people one group hopes to reach with its digital tool, and by when. For Ask Aya, the AI support tool the National Domestic Workers Alliance (NDWA) built on Claude, the target came from Alistair Stephenson, NDWA's Chief Strategy and Impact Officer. In a Q&A with Anthropic, he said NDWA's immediate focus was growing toward its goal of bringing 10% of the 2.2 million domestic workers in the U.S. into Ask Aya in the next 36 months. The 2.2 million figure is an estimate of the workforce of nannies, house cleaners, and home care workers that NDWA represents. The officer should record it as a goal stated at the time of that conversation, with the 36 months counted from then.